Before resending a saved conversation to start a fresh Claude message thread (beta, header `message-threads-2026-08-12`), check it for caching markers that your code attached to message blocks on past turns. Clear them from the earlier messages and leave one on the final block. Within the old thread, where the Messages API held the conversation, no such cleanup was possible, since a marker can't be relocated or deleted once sent. These markers are `cache_control` breakpoints, and a request with `thread` may carry no more than 4 of them.